A school-administration product includes scripts that turn grade data into report cards. They import a few libraries that happen to be on the developer's laptop, and nobody has written down which ones. The scripts are about to ship inside an Agent Skill, a directory with a `SKILL.md` instruction file that Claude uses in the code execution environment.

Two steps are expected of a Skill author here. The first is to list every required package in `SKILL.md`. The second is to check the Code execution tool documentation and verify that each listed package is available. The check matters because what a Skill can install depends on the platform. A Skill on claude.ai can install from npm and PyPI, whereas one running through the Claude API has neither network access nor runtime package installation, so a missing library cannot be added during a run.